Nadia runs two checks before Claude Code's tool calls. One protects her production scripts and must never be skipped. The other only logs commands for her own curiosity and shouldn't hold up work when it breaks.

She uses Code Mode, the experimental Claude Code feature in which Claude writes JavaScript that makes tool calls, on v2.1.329 or later. For `command` and `http` `PreToolUse` hooks, the `onFailure` setting decides what happens to a call from code:

| `onFailure` | Hook times out | Hook fails another way, such as a missing script |
| :- | :- | :- |
| `"block"` | Refused | Refused |
| `"continue"` | Goes on to permission checks | Goes on to permission checks |

The protective hook gets `"onFailure": "block"`, and the logging hook gets `"onFailure": "continue"`. With `"continue"`, the call still faces permission checks. A hook that appears in several settings files needs the same value in each.